Self-hosted Claude Managed Agents is priced through a conversation with Anthropic: contact your Anthropic account team to get the pricing. Claude Managed Agents in general is billed on two dimensions, tokens and session runtime, but a developer planning the self-hosted option should ask the account team for its price instead of assuming that the publicly listed Managed Agents rates cover it.